A vineyard cooperative runs a harvest-log summarizer on a small server in its cellar office. The machine has no identity provider to vouch for it, and the developer needs some credential that lets the program call Claude.

A Developer API key fits this setup. It's a secret that you create in the Claude Console and send with each request. Such keys suit servers where no identity provider is available, and also tools that require a key.

Claude Platform has two kinds of API key, and they do different jobs. A Developer API key calls Claude, while an Admin API key manages an organization. The summarizer calls Claude, so it needs the Developer kind.

A key isn't always necessary. Claude Platform also has authentication methods that use no key at all, so a workload in a different environment might not need one.